An IT administrator at a contract research organization keeps an inventory of every tool that each Claude add-on brings in. The regulatory team has asked for a new plugin, and he needs the exact tool names for his records before approving it.

The plugin is Rhizome AI, a regulatory research plugin in the Claude Marketplace, and its listing shows ten tools:

```
rhizome_conversation_message
rhizome_conversation_wait
rhizome_conversation_read
rhizome_conversation_list
get_rhizome_conversation
rhizome_document_read
rhizome_search
rhizome_dataset_list
rhizome_conversation_display
rhizome_conversation_stop
```

Seven of the ten names contain the word "conversation." The other three are `rhizome_document_read`, `rhizome_search` and `rhizome_dataset_list`. When copying the names, he should note that `get_rhizome_conversation` is the only one that does not begin with `rhizome_`. The listing lives at claude.com/marketplace/plugins/rhizome-ai, where the plugin is installed with "Add to Claude."